**Client View and Component View compared: how the calls look**

The Zoom Meeting SDK for Web offers two integration options: Client View, a full-page meeting with the familiar Zoom UI, and Component View, an embeddable meeting with a Promise-based API. The zoom-meeting-sdk-web skill, which belongs to the partner-built Zoom plugin in Anthropic's knowledge-work-plugins repository, lists the common methods of each. Client View methods sit on the `ZoomMtg` object and take an options object. Component View methods sit on a `client` object.

| Task | Client View | Component View |
|---|---|---|
| Current user | `ZoomMtg.getCurrentUser({ success: (res) => ... })` | `client.getCurrentUser()` |
| Participant list | `ZoomMtg.getAttendeeslist({})` | `client.getParticipantsList()` |
| Audio control | `ZoomMtg.mute({ userId, mute: true })`, `ZoomMtg.muteAll({ muteAll: true })` | `await client.mute(true)`, `await client.muteAudio(userId, true)` |
| Password field when joining | `passWord` | `password` |

Client View delivers the current user through its `success` callback, at `res.result.currentUser`, whereas Component View code assigns the return value of `client.getCurrentUser()` directly.

The skill's two lists also differ in what they cover. For Client View it shows chat, sent with `ZoomMtg.sendChat({ message: 'Hello!', userId: 0 })`, in which a `userId` of 0 addresses everyone. For Component View it shows video control through `await client.muteVideo(userId, true)`, along with `client.leaveMeeting()` and the host-only `client.endMeeting()`.

The password spelling matters when code moves from one view to the other. Component View's `await client.join()` takes an all-lowercase `password`. Its four required fields are `signature`, `sdkKey`, `meetingNumber` (a string or a number) and `userName`. It additionally accepts `zak` for the host's ZAK token, `tk` for a registration token, and an optional `userEmail`.